The Superhuman Docs plugin for Claude supports four kinds of work, according to its listing in the Claude marketplace. Users can describe a new doc or table in simple terms and have it created. They can have rough notes turned into polished write-ups that are ready to share. Existing tables and charts can be updated without leaving the conversation. Content can also be searched directly from Claude, so there is no need to dig through the workspace.